It is an hour before afternoon practice, the sky is hazy, and a school athletic director must decide whether teams go outside. He cares about the present moment: the weather, its effects, any warnings in force and the state of the air.

The Vaisala Xweather plugin, listed in the Claude marketplace, provides access to real-time weather along with forecast and historical weather. Its current-conditions tools include four whose names match his concerns:

```
xweather_get_current_weather
xweather_get_current_weather_impacts
xweather_get_current_active_weather_alerts
xweather_get_current_airquality
```

All four carry the word `current` after the `xweather_get_` prefix, which sets them apart from the plugin's tools named `forecast` or `historical`. In order, the names refer to the weather itself, weather impacts, active weather alerts and air quality. Note that `airquality` is spelled as one word. The plugin is added through the "Add to Claude" link on its listing.